**"Failed to create marketplace. Try again." on a gitlab.com project**

This error can appear when a Claude Team or Enterprise owner adds a gitlab.com project as an organization plugin marketplace. Check the project's visibility, which has to be private or internal, since public gitlab.com projects can't act as organization marketplaces. Repositories on github.com must be private or internal too. Besides those two sites, the repository may live on GitHub Enterprise Server or on a self-managed GitLab instance. The private-or-internal requirement is the synced repository visibility limit.